# Questions people ask before installing Claude Code

**What do I need in order to use Claude Code in a terminal?**
You need a terminal or command prompt, a code project, and one form of access: a Claude plan that includes Claude Code, a Claude Console account, or a supported cloud provider.

**Which accounts can I log in with?**
Claude Pro, Max, Ultra, Team and Enterprise are the recommended options. Claude Console, which gives API access with pre-paid credits, also works. The enterprise cloud providers are Amazon Bedrock, Google Cloud's Agent Platform and Microsoft Foundry. An organization may instead run a self-hosted Claude apps gateway for its people to sign in through.

**Does Claude Code exist only as a CLI?**
No. There is a web version at claude.ai/code and a desktop app. Developers who work in an editor can use it in VS Code or JetBrains IDEs, and CI/CD pipelines can use it with GitHub Actions or GitLab.

**Can my Linux distribution's package manager install it?**
On Debian, Fedora, RHEL and Alpine, Claude Code can be installed with apt, dnf or apk. The native install remains the recommended method.

**I installed it, but the shell cannot find `claude`. What now?**
Test the installation with this command:

```bash
claude --version
```

If the shell replies `command not found` or `not recognized` for `claude`, verify your PATH, which is the list of directories that the shell searches for commands.